The Vaisala Xweather plugin, according to its listing in the Claude marketplace, is designed to support operational decisions. The listing says this support rests on two kinds of weather conditions: those that have been observed and those that are forecast. This design goal appears alongside the plugin's broader description as a way to reach real-time, forecast and historical weather intelligence.